The `/research-equity` command of the LSEG Financial Analytics Plugin, a partner-built plugin in Anthropic's `anthropics/financial-services` repository, declares its arguments in its front matter:

```
argument-hint: "<ticker e.g. AAPL> [period e.g. FY2024-FY2026]"
```

The hint shows a ticker first, with AAPL as the example, followed by a period such as FY2024-FY2026. For domain knowledge on fundamental analysis and on interpreting estimates, the command refers to the plugin's **equity-research** skill.